**Is `anthropic-version` mandatory when I create an RBAC Group? And if I send it, what value?**

It's optional. The Claude API's Create RBAC Group endpoint, `POST /v1/organizations/rbac_groups`, accepts `anthropic-version` as an optional header whose value is a string. If you want to include it, the example request in the Claude API reference sends `2026-10-21`, which in curl looks like this:

```bash
-H 'anthropic-version: 2026-10-21'
```

That same example also sets `Content-Type: application/json` and an `Authorization` header with a Bearer token. The endpoint belongs to the beta organization API and is limited to Claude Enterprise organizations.